A conference-planning tool has a lead agent that gives catering to a helper. The developer's design has that helper pass menus, staffing and equipment rental down to three helpers of its own.

That second layer doesn't work with subagents in Claude Managed Agents multiagent orchestration (beta), because delegation goes one level deep. A subagent is an agent that receives a task from the agent the session runs, and the chain stops there.

The workable design is flat. The lead agent hands out menus, staffing and rentals as three separate tasks, each to its own subagent. It reads what each one reports and determines the next step itself, for example sending the staffing subagent a follow-up once the menu turns out to need plated service. A session holds at most 25 child threads at a time, idle ones included.